SEP-1024, created on 2025-07-22 for the Model Context Protocol (MCP), establishes a best practice for MCP clients that has two parts. The client obtains the user's explicit consent before it executes any command that installs a local MCP server, and the client is completely transparent about the command it is going to run. The proposal has Final status and records the design as accepted, so the current MCP specification remains the authority on requirements.